At a car-rental company, a single Claude Console organization carries both the booking chatbot that renters talk to and the code-review helper that engineers use. The enrollment question offers two choices, and neither seems to describe the mix.

When getting Enterprise Frontier Safeguards (EFS), in beta on Claude Platform, an organization with both uses chooses **Customer use** in the Verification Portal. The portal can then create a separate **Internal use** organization or link one that already exists. Both paths link the two organizations, and the link can't be undone, so the team should be sure which organization it wants before continuing. The last step is moving internal traffic, here the code-review helper, to the **Internal use** organization. Choosing **Customer use** can take effect immediately and ends access that's only for internal use.